**Q: I've used LlamaIndex for a while with other models. What import and constructor does the Claude Cookbook use to make Claude the LLM?**

It uses LlamaIndex's `Anthropic` class, from the `llama_index.llms.anthropic` module. The Python notebook "RAG pipeline with LlamaIndex" (March 1, 2024) writes:

```python
from llama_index.llms.anthropic import Anthropic
llm = Anthropic(model="claude-opus-5-5")
```

The model string `claude-opus-5-5` selects Claude Opus 5.5. Earlier cells install `llama-index-llms-anthropic` and set the `ANTHROPIC_API_KEY` environment variable. Once the object exists, the notebook registers it on LlamaIndex's `Settings` object before loading and indexing any documents:

```python
from llama_index.core import Settings
Settings.llm = llm
```